A design engineer wants several versions of a bracket generated and then compared. His shop models everything in SolidWorks, and he wonders how far he can get.

In Anthropic's Claude for Manufacturing plugin, the skill that generates CAD variants is `design-space-explore`. It needs a live CAD connection, either Autodesk Fusion on the desktop or a CAD system connected through the `custom-connector` skill. There is no fallback. The plugin's README says no MCP exists for SolidWorks, Creo, NX or Inventor, so a shop running one of those has no path to that one skill, and his shop is among them.

The partner skill, `trade-study-report`, is unaffected. It reads a variant manifest that a person can fill in by hand. He can build the bracket versions himself, fill in the manifest and still use `trade-study-report`.